`session_context.sessionPassword` is the field a Zoom Video SDK app on Linux sets when the session it is joining requires a password. The Zoom plugin's troubleshooting guide shows it like this:

```cpp
session_context.sessionPassword = "password";
```

Two error codes relate to it. Code 3008, named Session_Need_Password, means a password is required, while code 3009, named Session_Password_Wrong, means the password supplied is wrong.